**Q: I'm pretty new to MCP and keep seeing people mention interactive UIs and jobs that run a long time. Did those get bolted onto the main protocol, or do they live somewhere else?**

They live in extensions. In the fifth spec release of the Model Context Protocol (MCP), announced in Anthropic's Claude changelog on July 28, 2026, MCP Apps and Tasks ship under a versioned extensions framework. The changelog lists this change as "Standardized extensions" and describes the framework as a formal path for adding things like interactive UIs and long-running work without changing the core protocol. Capabilities of that kind therefore come in through the extensions framework, and the core protocol does not have to be altered to accommodate them.